**Where `discovery_base` and `ca_cert_pem` sit in an issuer record**

Someone looking for `ca_cert_pem` or `discovery_base` in a Claude API federation issuer finds them one level down, next to a `type` of `"discovery"`, inside the object called `jwks`. Three other fields are not nested that way and belong directly to the issuer: the boolean `check_jti`, the number `max_jwt_lifetime_seconds` and the timestamp `jwks_polling_disabled_at`. This layout comes from the example response of List Federation Issuers, `GET /v1/organizations/federation_issuers`.